**Q: How would I draw boxes around faces in a Zoom Video SDK for Web video feed?**

Combine the face-api.js library with `VideoProcessor`, the Zoom Video SDK for Web class that modifies frames before transmission. The partner-built Zoom plugin's Video SDK Web reference shows this with an async `processFrame(input, output)`. The method draws the original frame, awaits `faceapi.detectAllFaces(input)`, outlines each detection's bounding box with `ctx.strokeRect`, and returns `true`.

```javascript
// video-processor-worker.js
import * as faceapi from 'face-api.js';

class FaceDetectionProcessor extends VideoProcessor {
  async processFrame(input, output) {
    const ctx = output.getContext('2d');
    ctx.drawImage(input, 0, 0);

    const detections = await faceapi.detectAllFaces(input);

    detections.forEach(detection => {
      const box = detection.box;
      ctx.strokeStyle = '#00ff00';
      ctx.lineWidth = 2;
      ctx.strokeRect(box.x, box.y, box.width, box.height);
    });

    return true;
  }
}
```